`envHelperTtlSec` is an integer with a default of 300 on a `stdio` entry of `managedMcpServers` in Claude Desktop on 3P. It sets the maximum age, in seconds, of a cached result from `envHelper`, the script that prints a local MCP server's environment variables. The limit applies when the server starts or restarts. Set it at or below the token lifetime. Otherwise a server that crashes on an expired token can restart with the same cached values until the time is up.

```json
{
  "name": "tickets",
  "transport": "stdio",
  "command": "/usr/local/bin/tickets-mcp",
  "envHelper": "/usr/local/bin/tickets-env.sh",
  "envHelperTtlSec": 120
}
```